**Q: Can we switch our Claude Desktop users from our cloud provider to Claude Enterprise now and roll out the app update afterward?**

Reverse the order. Get every computer onto Claude Desktop 4.16336.0 or later first, then make the configuration change. A user's work migrates on whatever version is installed the first time they open Claude Enterprise after the change.

The minimum is higher if Anthropic has turned on the migration of memory for your organization, which it does separately for each organization (your Anthropic account team can confirm). In that case, update every computer to 6.6395.0 or later. Earlier releases can move a migrated project to the user's Claude account before Claude has copied its memory, and that project's memory then isn't copied.